**Q: My chat UI has a stop button that calls `interrupt()` in the Claude Agent SDK for TypeScript. How can I tell whether the last assistant message was finished or chopped off halfway?**

Check the `aborted` field on the assistant message. Beginning with version 0.3.214 of the TypeScript SDK, assistant messages truncated by `interrupt()` carry `aborted: true`. The flag was added so that consumers can distinguish a mid-stream partial from a completed message. In a chat interface, you could label a message with `aborted: true` as stopped and display the others normally. The flag requires version 0.3.214 or later.